Taking the first pass on a contract review, research and drafting is the role Anthropic shows for Claude in legal work, with Claude drawing on the systems a legal team already has in use. Anthropic demonstrates this under the heading "Where Claude fits in legal work," one of the topics of its on-demand webinar "How legal teams can get started with Claude."